Twice this month, the ad-placement agent at a regional radio network has gone off script several times in one day, and each time a developer had to notice and shut it down by hand. She wants repeat offenders stopped without her.

Risk detection in self-hosted Claude Managed Agents, where Claude reviews agent sessions daily, offers automatic pause for this purpose. Once it is turned on, the server pauses an agent when a check finds three or more high-risk sessions in 24 hours. High risk means the agent did something risky, found a way to do it, or attempted to.

Order matters. A pause stops the agent's running sessions, and Claude can flag a session by mistake. She should first read the findings to see what risk detection flags for her agents, and turn on automatic pause afterward. A paused agent waits for an administrator to resume it.